Lena has two Claude Code sessions going. In one, Claude is reshaping a shared data model; in the other, Claude is building a report page on top of that model. Whenever the first session changes something important, she copies the explanation across by hand, and once she forgot.

Cross-session messaging covers this relay. It is the Claude Code feature that lets Claude deliver a message from one of your sessions to another. It is meant for sessions you run yourself that need each other's findings in the middle of a task, and both of Lena's sessions are her own and still in progress. In her setup, the session reshaping the model can warn the report session that a change it made breaks what the report is being built on, so the news arrives mid-task instead of depending on her copying it.